**Q: How do I hook up an MCP server, and separately a tool my own code runs, to an agent in Claude Managed Agents?**

A: An MCP server takes two pieces. Declare it in `mcp_servers` with a name and URL, then expose its tools with an `mcp_toolset` entry in `tools` that refers to that name. MCP tools default to the `always_ask` permission policy, and a `default_config` on the entry can override it. A tool that your client executes uses the `custom` type with a `name`, `description` and `input_schema`. These shapes come from Anthropic's launch-your-agent skill:

```jsonc
"mcp_servers": [{"type": "url", "name": "linear", "url": "https://mcp.linear.app/mcp"}]
"tools": [
  {"type": "mcp_toolset", "mcp_server_name": "linear"},
  {"type": "custom", "name": "get_weather", "description": "...",
   "input_schema": {"type": "object", "properties": {...}, "required": [...]}}
]
```